An estimator has already said yes to bidding a repeat part with no geometry estimate, and she is surprised when Claude stops to ask again instead of pricing it.

The quote-build skill in Claude for Manufacturing requires Gate 3, the estimator's approval of operations and tolerances, for such a line in Chain 1 too. This applies where `rfq-to-quote` is running or an intake form was loaded (saved earlier or not, whatever its bid decision) and no Gate 3 entry names the line at this revision. Claude shows the operation list and tolerance reading and stops for her yes, computing no hours or price for that line in that turn. A yes to the bid is not this yes.

The yes is recorded in `gates_passed`, using the routing's revision where the line has none. An explicit override is recorded too. A price counter on an already released quote does not ask again.